**Q: Before I set `isLocalDevMcpEnabled` to `false` in Claude Desktop on 3P, I want to be sure I won't break our own tooling. Will the MCP servers we ship as an organization keep working in Code sessions?**

Mostly, yes. With `isLocalDevMcpEnabled` set to `false` and `allowedPluginMcpServers` unset, Code sessions refuse local (stdio) MCP servers from marketplace plugins, user-installed plugins and users' own Claude Code configuration, apart from plugins you require or install automatically. That limit doesn't cover your managed servers (the ones in `managedMcpServers`) or the servers from the organization plugins directory.

The exception is that directory's `.mcpb` and `.dxt` files, which are subject to the limit. Check the organization plugins directory for servers packaged in those formats before you change the key.